**Q: I dispatch Claude Code cloud sessions to our self-hosted environment. Can I tag them, say with a size, and maybe pass a token the same way?**

Tags yes, tokens no. The `--metadata <key=value>` flag, used with `--environment`, labels the new session for the orchestrator's `--hook-label`. It requires Claude Code v2.1.328 or later.

```bash
claude -p "Run the build" --environment ccpool_abc123 --metadata size=large
```

Here `ccpool_abc123` is the ID of the self-hosted environment and `size=large` is the label. The flag is repeatable, so add another `--metadata` for each additional label. Don't put secrets in labels, which rules out using one to carry your token.